`mcp_server_name` is the field of an `mcp_toolset` entry that links it to a remote server in the Claude API's MCP connector (beta). Its value must match the `name` of a definition in `mcp_servers`. Each server listed in `mcp_servers` needs exactly one toolset pointing at it, and a request that leaves out the `mcp_toolset` entry is rejected as a validation error. In this Python fragment both sides use `example-mcp`:

```python
mcp_servers=[{"type": "url", "url": "https://example/sse", "name": "example-mcp"}],
tools=[{"type": "mcp_toolset", "mcp_server_name": "example-mcp"}],
```